Batch-to-streaming conversion and monolith decomposition are common modernization patterns, and some organizations handle them with established playbooks. Those organizations also use automated testing to ensure compatibility, and they have documented each subroutine and mapped each dependency. Within the four-level example maturity model in Anthropic's code modernization playbook, this set of practices defines the third level, which is called Systematic.